**"Creative lenses" in Claude Academy's creative work course: how many, and which ones?**

Two lessons make up the section called "The Creative Lenses" in the Claude Academy course "AI Fluency for creative work". The first is "The creative value lens", and the second is "The production lens". This section comes directly after the Introduction, whose lesson is "Welcome to AI Fluency for creative work". Once you have gone through the creative value lens and the production lens, the course outline moves on to the section "The AI Fluency Framework" and its lesson "The 4D Framework".